**Keeping the question before GitHub merges, pushes, and deletions**

An administrator of a third-party (3P) Claude Desktop deployment who wanted Claude to keep asking before seven built-in GitHub connector tools had to act ahead of the update to v19.28495.1 (2026-12-15). The tools are `delete_repository`, `delete_file`, `merge_pull_request`, `push_files`, `create_or_update_file`, `pull_request_review_write`, and `actions_run_trigger`. From that release, a tool among these that is named as `allow` runs with no question. The way to preserve the prompt is the value `ask` for that tool in `toolPolicy`.